**The MCP endpoint**

The MCP endpoint is the single HTTP endpoint path that a Model Context Protocol (MCP) server exposes under the Streamable HTTP transport, revision 2026-07-28. Providing it is a MUST, and it has to support POST. A URL such as the following is a typical example:

```
https://example.com/mcp
```

The server behind this endpoint runs as an independent process and can handle multiple client connections.